**Q: What counts as an "investigation" in the grades 3–5 science plans that `k12-lesson-plan-creation` builds?**

Three kinds of activity qualify under the science reference of this skill from Anthropic's k12-teacher-skills repository: a lab, a data analysis, or an analysis of a scientific text. Each is a way for students to gather evidence during the 15–20 minute Investigation phase. Students get a clear SEP (science and engineering practice) role, so they know whether they are planning an investigation, analyzing data, or constructing an explanation from a text. They record their data in a structured format. The lesson plan also names at least three look-fors, each with specific student behaviors and teacher moves.